**Q: I'm new to Claude's Compliance API. When an organization's settings change, how does the feed tell me which setting moved and what it was before?**

Look at the `updates` array. `GET /v1/compliance/activities` lists compliance activities for your tenant, and a settings change arrives as a `ClaudeOrganizationSettingsUpdated` activity. Its `updates` array holds one object for each setting that changed. The object's `type` field names the setting, and its default is that setting's identifier. The old and new values are in `previous_value` and `current_value`:

```json
{
  "type": "claude_code_fast_mode_enabled",
  "previous_value": false,
  "current_value": true
}
```

Both value fields are optional and nullable, so a parser has to accept them missing or null. Their data type depends on the setting, so branch on `type` before reading them.